**Permanently removing a project document for compliance purposes**

When a project document has to be deleted for compliance purposes, the Claude API offers an operation that does it permanently. This is a hard delete: once the call succeeds, the project document is gone for good. The operation belongs to the Claude API's Compliance API and is named Delete project document. It works on a single document per request, chosen by the `document_id` value in the path `/v1/compliance/apps/projects/documents/{document_id}`.